While comparing outgoing traffic before and after an upgrade, the developer of a car-wash membership chatbot notices that a header normally filled in by the Claude API client now carries the team's own value. An old line of configuration sets a header with that name in different capitals.

This is the expected behaviour of the `anthropic` Python SDK 1.x. Header names are compared without regard to casing, the later entry with the same name wins, and headers that the SDK sets itself are included in that rule. A difference in capitals does not keep the two apart.

If the override is wanted, nothing has to change. If it is accidental, the developer finds the entry in `default_headers`, `extra_headers`, `with_options(default_headers=...)` or `ANTHROPIC_CUSTOM_HEADERS`, and removes it or gives it a name of its own.